**`get_weather`: an example Claude tool schema**

`get_weather` is an example tool that illustrates how a function is described to Claude for tool use. Its specification has a `name`, a `description` and an `input_schema`, the JSON schema that defines the arguments. The `input_schema` for `get_weather` is an object with a property named "location". That property is a string, and it is required.

```python
"input_schema": {
    "type": "object",
    "properties": {
        "location": {"type": "string"}
    },
    "required": ["location"]
}
```